**Q: What should a Seedance segment prompt look like in the QuickDesign UGC pipeline? I usually write a long paragraph describing the person and the room.**

The QuickDesign plugin's UGC video pipeline, which assumes Seedance 2.0 R2V (reference-to-video), uses the `@Image1` label for the reference image in place of verbatim identity descriptions. Its standard skeleton is:

```
@Image1 in the same exact setting throughout.
<one-sentence action/state for this segment>.
He/She/The person says: "<verbatim quoted speech>".
No music score. No subtitles or on-screen text.
Vertical 9:16 format.
```

The phrase "in the same exact setting throughout" is the pin that handles location continuity. The suppression lines about music and subtitles stay minimal, and the pipeline says not to enumerate the ambient sounds you want.